The foreword of The 2026 State of AI Agents Report opens with Anthropic's claim that, over the previous several months, AI agents had moved from experimental technology to infrastructure that enterprises use in production. It sets agents apart from traditional software, which waits for human input. Agents, in Anthropic's description, reason through problems, make decisions and take action autonomously, and the work they handle runs from multi-step coding workflows to cross-functional business processes.